**Q: Is there a real example of how fast Claude Tag gets from a bug report to a pull request?**

Campfire, which builds an AI-native ERP (enterprise resource planning software) for finance teams, provides one. Anthropic's "The Claude Tag guide for startups" (November 13, 2026) recounts that a Campfire engineer tagged Claude on a report that some of the finished answers from the company's AI agent weren't reaching users. Claude had a pull request open 21 minutes later, and it merged that afternoon. Claude Tag is the product that lets a team bring in Claude by tagging it in Slack.